To decide whether a vendor bill deserves a close look, a business can compare what it is being charged with what it ordered and what arrived. The charge comes from the bill, the order and its price come from the purchase order, and the delivery comes from the receiving ticket or packing slip. If the three documents agree within tolerance, a glance is enough. This comparison is the three-way match used by ap-processor, a skill in Anthropic's small-business plugin, published in the anthropics/knowledge-work-plugins repository on GitHub.